**One working session doesn't prove the move succeeded**

A freshly created session running a command covers only half of the verification after self-hosted Claude Managed Agents sandboxes move to `v1beta1` on GKE. An older session has to run a command as well. Even with both working, leave any maintenance exclusion alone if either version check still reports `v1alpha1`. When one of the sessions can't run its command, look for the reason in the dispatcher's log with `kubectl -n cma logs deployment/cma-dispatcher`.